**Headers of the Claude API's Get Environment endpoint**

Get Environment (`GET /v1/environments/{environment_id}`, a beta endpoint of the Claude API) lists three headers, and each one is marked optional:

- `anthropic-version` takes a string.
- `anthropic-beta` takes an array of AnthropicBeta values.
- `anthropic-workspace-id` takes a string.

Only `anthropic-beta` has an array type. Example requests set `anthropic-version` to `2026-10-21` and `anthropic-beta` to `managed-agents-2026-04-01`, and the Claude Platform on AWS example adds `anthropic-workspace-id`.